A genealogy site has scanned a 420-page parish register and wants Claude to trace family names across the whole book. Its upload code slices every job into groups of 100 pages, and names that span two groups get missed.

The figure of 100 was the earlier media limit on the Claude API, that is, the number of images or PDF pages allowed in one request. On March 13, 2026, Anthropic raised that limit from 100 to 600 images or PDF pages for each request when using the 1M token context window. The higher number was tied to that window, which left beta the same day for Claude Opus 4.6 and Claude Sonnet 4.6.

On either model, the 420-page register came in under the 600 limit for a single request. A 900-page volume would still exceed 600 and need splitting.